**Cleanup keys ignored under `Settings` on macOS**

Admins who deliver Claude Code configuration through a macOS managed preferences profile may find two cleanup values having no effect. Since Claude Code 2.1.345, released December 10, 2026, those values were ignored again if they sat under `Settings`, as had been the case before version 2.1.341. The remedy is to set them outside `Settings`. The two keys are `cleanupPeriodDays` and `desktopSessionCleanupPeriodDays`.